Claude Tag, Anthropic's agent for team channels, reported a limit on its own testing during Firecrawl's September 15 layout fix. The live page sat behind a login, so Claude stated that it had checked the layout on an isolated copy. Anthropic's case study notes that this let Firecrawl cofounder Eric Ciarla know what was still unverified, and he then reviewed and merged the pull request.